Data exports let the Primary Owner of a Claude for Work organization (Team or Enterprise plan) request access to a member's user data. The Primary Owner is the person the organization designates to manage members' Work accounts and their data. An export may contain the member's conversations with Claude, the files the member uploaded, and the member's usage patterns.